CREparser Deal Review, a connector in the Claude marketplace, reads the documents behind a commercial real estate deal. Its listing names rent rolls and T12 operating statements, which it accepts as PDF, Excel or CSV files. The same description also names three further document types that the connector reads: offering memoranda (abbreviated OMs), loan agreements and leases.